# Worked example: reading four Claude Code Security activities

A call to the Compliance API endpoint `GET /v1/compliance/activities` returned the entries below. They are abridged: `actor` and other common fields are removed, and angle brackets mark placeholders.

```json
[
  {"type": "claude_code_security_scan_project_updated",
   "action": "settings_updated",
   "scan_project_id": "<project>",
   "access_via": "organization_capability",
   "updated_fields": ["scan_effort"]},
  {"type": "claude_code_security_scan_schedule_updated",
   "cadence": "<cadence>",
   "scan_project_id": "<project>"},
  {"type": "claude_code_security_scan_schedule_deleted",
   "scan_project_id": "<project>"},
  {"type": "claude_code_security_vulnerability_updated",
   "action": "fixed",
   "scan_id": "<scan>"}
]
```

**Entry one** is a settings change on a scan project. Its `updated_fields` array lists `"scan_effort"` as the setting that changed. This optional array is empty for every `action` other than `"settings_updated"`.

The same entry's `access_via` explains how the actor was authorized. The value `"organization_capability"` means one of the organization's all-projects capabilities, such as "Manage all projects", which apply to every project in their workspace. The alternatives are `"owner"` for the scan project's owner, `"member"` for an individually added member, `"organization_share"` when the project is shared with the actor's organization, `"organization_admin"` for an administrator of the organization's security scanning, and `"unspecified"`.

**Entry two** shows that a recurring scan schedule was set or replaced for the project. The `cadence` field is a string, and both operations use this one activity type.

**Entry three** shows that a recurring schedule was deleted. It names the project through `scan_project_id`.

**Entry four** concerns a vulnerability finding that was marked fixed. This type also covers findings that are dismissed, restored or reopened, and its other `action` values are `"dismissed"`, `"restored"`, `"unfixed"` and `"unspecified"`. No `dismissal_reason` is set here, because that categorized reason is only set when a finding was dismissed.